An agent on the Claude API loses its earlier reasoning after one turn, yet a comparison of the two requests shows an untouched history and only a different `model` value. Nothing was edited, because `model` is not part of the conversation record that preserved thinking verifies. The turn went to a model unable to read the stored `thinking` blocks, which happens with downgrades, fallbacks and cheaper-model routes. This outcome of the model check is named `model_binding_mismatch`, and unlike the breaks caused by history edits it arrives without a `pattern` or a header.